The template lifecycle described by the legal-response skill in Anthropic's Legal Productivity Plugin has seven stages. Creation drafts the template from best practices and team input. Review is the legal team's review and approval of its content. Publication adds it to the template library with metadata. Use means generating responses with it. Feedback and Update follow, and Retirement closes the cycle by archiving templates that are no longer applicable.